# Questions and answers: interface controls in Claude Code 2.1.334

These answers cover input and display features added in Claude Code 2.1.334 on December 1, 2026.

**Why does `/model` show a search box for a colleague but not for me?**
The box depends on list length, and it appears once there are more than 25 models. It finds entries by model name or by model ID.

**How do I use `s` or the number keys when that search box is showing?**
Press ↓, and those keys become available.

**Can a mod's pane take over the whole terminal?**
Yes, in fullscreen mode. A mod that uses `placement: "full"` has its pane fill the terminal, and pressing Esc ends that. With `autoFocus`, the mod's `Client` takes keys from the start.

**Can I change a message that is waiting in the queue in VS Code?**
In the extension's new look, queued messages offer Remove, Edit and Send now.

**What can I do with a failed reply there?**
The new look puts a Try again button under replies that failed because of a server error, an overload or a lost connection.

**How do I respond to one part of a reply?**
Select the text. The new look offers Quote and Side question as buttons, in the right-click menu and in the Command Palette.

**Are diagrams supported?**
Mermaid diagrams appear in Claude's replies in the new look, with Show source for reading their text.

**How do I leave the new look?**
Choose "Turn off new look…" in its command menu.